One long-lived secret has been copied between three projects at a board-game publisher, and the newest, a rules-answering agent, is about to become the fourth. The developer would like this application's access to be narrower.

For an application that calls the Claude API to run Claude Managed Agents (beta, header `managed-agents-2026-04-01`), the recommendation has an order of preference. Where you can, authenticate with a Workload Identity Federation rule that is enabled in one workspace only. Where that is not possible, use an API key scoped to one workspace.

Both options tie the application's credential to a single workspace, so the rules-answering agent should stop reusing the shared secret. Teams on Claude Models on Google Cloud (Anthropic managed) should learn how access through Google Cloud IAM works before depending on workspaces to limit access.